Immediate liquidity is measured by subtracting Inventory from Current Assets and dividing the result by Current Liabilities, which yields the Quick Ratio. Short-term liquidity leaves Inventory in, so Current Assets divided by Current Liabilities yields the Current Ratio. The treatment of Inventory is the only difference between the two formulas. Claude computes them when credit analysis is prompted by the user or required by the template, following the 3-statement-model skill in Anthropic's anthropics/financial-services GitHub repository.